**Q: Is there an Anthropic plugin that helps with building apps on the Claude Agent SDK? What does it actually cover?**

Yes, the Agent SDK Development Plugin. It lives in the folder `plugins/agent-sdk-dev` of Anthropic's `claude-plugins-official` GitHub repository, and its job is creating and verifying Claude Agent SDK applications in Python and TypeScript. Its README describes it as covering the whole lifecycle of such an application, from initial scaffolding to verification against best practices. In practice that means two things: it helps start a new project on the latest SDK version, and it checks that the application follows the patterns in the official documentation.